**Second `tool_result` block for an earlier call (async tools, Claude Messages API)**

A second `tool_result` block is how an application delivers the outcome of a call that it first answered with `status: "running"`. The block repeats the earlier call's `tool_use_id` and goes in the application's next `user` message. When it is the final result, it needs no `status` field. The same message can also answer a `wait` call, which Claude makes when it has nothing else to do until a result arrives. These two blocks share one message:

```json
[
  { "type": "tool_result", "tool_use_id": "toolu_02", "content": "A result arrived." },
  { "type": "tool_result", "tool_use_id": "toolu_01", "content": "Job 7 finished: build succeeded." }
]
```